Marta has just tried to connect her company's code host to Claude, and the screen tells her that she needs to be an owner of the GitHub organization. She checks her GitHub role and finds that she is already an owner.

The attempt took place in Claude's Organization settings > Git providers, at claude.ai/admin-settings/source-control. Her company has zero data retention (ZDR) enabled for Claude Code, and in that setup this ownership error may appear even for people who do own the GitHub organization. The message doesn't describe the real cause. ZDR organizations can't link the Claude GitHub App, because linking needs Anthropic to store the GitHub connection and ZDR doesn't permit it. Marta's role needs no change. If her company requires the link, she should raise the ZDR configuration with its Anthropic account team.